Every month, Olu messages each team lead at the insurance company where he manages developer tooling, asks whether their engineers use the internal deployment helper, and pastes the replies into a spreadsheet. The replies arrive late and rarely agree with each other.

The helper is a plugin, a package of pieces such as skills and commands, that his organization rolled out to its Claude Code users. Claude Code is Anthropic's command-line coding tool. For a plugin distributed this way, OpenTelemetry events answer organization-wide questions about the plugin. Olu's question spans every team rather than one person's session, so those events are the data to use in place of the hand-built survey.

The developer portal is not the place for this case, since its usage figures cover plugins and connectors listed in Anthropic's directory.